The membership bot for a car-wash chain has its first function described and ready. Its developer places that description in a plain slice, assigns the slice to the request, and gets a type error from the Go compiler.

In the Claude API's Go SDK, the `Tools` field of `anthropic.MessageNewParams` holds `anthropic.ToolUnionParam` values, a union with one `Of*` field per kind of tool. A custom `anthropic.ToolParam` must be wrapped, and it goes in by pointer through `OfTool`:

```go
// addTool is an anthropic.ToolParam defined earlier
tools := []anthropic.ToolUnionParam{{OfTool: &addTool}}

resp, err := client.Messages.New(context.Background(), anthropic.MessageNewParams{
    Model:     "claude-opus-5-6",
    MaxTokens: 16000,
    Messages:  messages,
    Tools:     tools,
})
```

Note the `&`: the field takes the tool's address. Anthropic-defined tools use the same wrapper with their own field, such as `OfWebSearchTool20260318` for web search, so they can share the slice with the custom tool.